# Architecture decision record: ending repeated full uploads in a Java agent

**Context.** Our agent runs on the Claude API with the Java SDK thread helper, message threads (beta, `message-threads-2026-08-12`), server-side fallback and compaction at a token threshold. A thread saves work only while the helper sends continue requests with new messages alone. Three conditions can make it upload the whole conversation on every turn.

**Decision 1: fallback turns.** The API stores no turn that a fallback model wrote, so the helper sends a full create request each turn until the requested model answers. When we prefer to stay on the fallback model, we start a new thread from `thread.params()` with that `model` and without `fallbacks`, using parameters that model accepts.

**Decision 2: compaction.** After `stop_reason: "compaction"`, the helper's next turn gets a 404. It then replays everything, including the compaction block, or stops using `thread`. Because messages precede the block, the API might not store that replay, and then the helper replays every turn or stops using `thread`. We therefore check that the block's `content` is not `null` and start a new thread from the params, with `messages` set to one `assistant` message holding only the block. If `stop_reason` is `"refusal"`, the helper took back that call's messages, so our next request includes them.

**Decision 3: unstorable conversations.** When the first continue request after a replay returns `thread_not_found` again, the API might be unable to store the conversation. We create the helper with `unsupportedRequestBehavior` set to `CONTINUE_UNTHREADED`, so it stops using `thread` at that point instead of replaying on every turn.

**Consequence.** That setting also means the helper carries on without `thread` after `thread_unsupported_request`.